A science museum's visitor chat began as one Python script, with the API key pasted into the client constructor and the conversation kept in a global list. The developer wants a tidier starting point before adding a Streamlit interface.

Anthropic's car insurance support chatbot puts this setup at the top of `chatbot.py`:

```python
from config import IDENTITY, TOOLS, MODEL, get_quote
from anthropic import Anthropic
from dotenv import load_dotenv

load_dotenv()


class ChatBot:
    def __init__(self, session_state):
        self.anthropic = Anthropic()
        self.session_state = session_state
```

Four names come from `config`: the system prompt `IDENTITY`, the tool list `TOOLS`, `MODEL` (set to `"claude-opus-5-6"`) and the quote function `get_quote`. The Anthropic Python SDK client is created with no arguments, and the Claude API key is set as the `ANTHROPIC_API_KEY` environment variable. The message history belongs to the session state passed into the constructor, where `session_state.messages` holds it. The museum would import its own tool function in place of `get_quote`.